**Q: What are the basic create, read, update and delete calls for Zoom workspaces, and can I fetch a QR code for one?**

All of them fall under the Workspaces tag of the Zoom Rooms API, according to the inventory in the partner-built Zoom plugin (`rooms.md`, repository anthropics/knowledge-work-plugins). Paths are relative to `https://api.zoom.us/v2`, and operation IDs are on the right:

```
GET    /workspaces                          listWorkspaces
POST   /workspaces                          createWorkspace
GET    /workspaces/{workspaceId}            getWorkspace
PATCH  /workspaces/{workspaceId}            updateWorkspace
DELETE /workspaces/{workspaceId}            deleteWorkspace
GET    /workspaces/{workspaceId}/qr_code    getWorkspaceQRCode
```

Listing and creating use the collection path, and the other three basic calls act on a single workspace by ID. The last line answers the QR question: a GET on `qr_code` returns that workspace's QR code.